A small object made of `"type": "user"` and a `user_id` appears twice in the Claude API's example response for a retrieved spend limit increase request. Both copies use the sample ID `"user_01WxYzAbCdEfGhJkMnPqRsTu"`, and both sit inside `spend_summary`. One is stored under `scope` and the other under `source`, in the example for the beta Get Spend Limit Increase Request endpoint.